**`could not be replaced` and `It was not replaced and the new copy was discarded` (Windows)**

These phrases appear in a Claude Code plugin install error on Windows. They describe the case where another program holds the installed copy of the plugin itself while the install runs. The message says that copy `could not be replaced` and adds `It was not replaced and the new copy was discarded`. The version you had before the attempt is therefore still installed.